**400 error on a request with a late result. The only recent change: we trim the available tools mid-conversation to keep Claude focused. Related?**

Check whether the wait tool got trimmed along with the rest. In the Claude Messages API, any request containing a running result (an async call still in progress) or a late result (delivered afterward for an earlier call) needs the wait tool to be available after the last message. If it isn't, the API returns a 400 error.

Mid-conversation tool changes, which are in beta, can still be used with async tools. Withdrawing a custom tool with a `tool_removal` block is fine, and its calls keep accepting late results. Exclude the wait tool from your trimming logic for these requests.